**The `user` message as a route for outside text**

The `user` message on the Claude Messages API can carry text from outside, for example a message that the application relays or a log that a user pastes in. With async tools, where a call stays `"running"` until its result is sent, Claude sometimes reads such text as the pending call's result. Sending every real result in a `tool_result` block doesn't rule this out. A risky step therefore can't depend on how Claude interprets that text.